Blocking a set of hosts and permitting only a set of hosts are different protections. One Claude Managed Agents (beta) networking mode offers just the first: code in the cloud sandbox can send requests anywhere on the internet apart from hosts on a general safety blocklist. A site missing from that blocklist is reachable, and the blocklist does nothing to restrict the agent's actions on it. Developers should not read it as an allowlist when they choose this mode, which is named `unrestricted`.